Claude Opus 5.5 was given an internal research test that Anthropic reported on November 12, 2026. The model wrote reports on a company's quarterly performance using only a saved snapshot of the web, in which the company's earnings release was hard to locate. An automated grader checked every figure and quote against the pages in the snapshot, and a single invented figure or quote meant the report failed. Across effort settings, 16 of the model's 18 reports passed.